**Which config file takes the files setting on Compose, and what goes in it?**

For a self-hosted Claude Managed Agents stack on Docker Compose, edit `compose.config.yaml`. First check that the host has 1 GiB of memory to spare, then add:

```yaml
files:
  store: {backend: directory, directory: {path: /srv/files}}
```

This gives the Files API, which is in preview, a directory store kept in the stack's `files` volume. Afterward, restart the server and sandbox service, with clients stopped and idle sandboxes given time to save their memory store files. Be careful with teardown from then on: `docker compose down -v` deletes the `files` volume along with every file in it.